To trial file rules while prompts and tool calls remain enforced, a Claude Enterprise organization using Inference hooks does the dry run in its own AI security server: return `allow` for every file frame, the request that asks for a verdict on a file, and record the real decision in a log. One cost applies. File frames that fail now add to the circuit breaker's count, and if it trips, prompts go unchecked as well. This workaround for the beta file checks exists because **Shadow mode** can't be limited to files and suspends blocking for prompts and tool calls also.